Valuation estimates and a venture capital (VC) exit predictor are two of the things that PitchBook clients can find in PitchBook's toolset for Claude. The exit predictor tool is called `pitchbook_get_vc_exit_predictor`, while the tool for valuation estimates is called `pitchbook_get_valuation_estimates`. Both names appear on the Claude marketplace listing for PitchBook Premium, which is powered by PitchBook's MCP (Model Context Protocol) server.